`EndConversation` is a Claude Code built-in tool that ends the session. Two situations lead Claude to use it. One is sustained abusive input, and such cases are rare. The other is your own request: you ask Claude to end the session, and then you confirm that request.